**Q: Is there a complete app built on the Claude API that I can deploy and pick apart? I learn better from a working project than from snippets.**

Yes, look at Claude Quickstarts. They are deployable applications built with the Claude API, and they live in the GitHub repository https://github.com/anthropics/claude-quickstarts. Since each one is an application you can deploy, they match your preference for a working project.

If you later want smaller pieces to reproduce in your own code, Anthropic has a separate resource for that: the Claude Cookbook at https://platform.claude.com/cookbook, which holds replicable code samples and implementations. For a deployable app, begin with the `anthropics/claude-quickstarts` repository.